The payroll-prep skill in Anthropic's Small Business plugin gives Claude a disclosure rule: whenever a payroll rule is assumed and not stated by the owner, Claude must say which one was applied. The example wording is "applied weekly overtime, no daily rule on file". The reason given is practical. An owner who sees that line can correct it in five seconds, whereas an owner shown only a total cannot.